The Kepler team, whose pipeline used Opus 4.7 and Sonnet 4.6 as of Anthropic's April 30, 2026 article, found that Claude produced better results when given precisely defined tasks. Those tasks were enhanced with structured domain knowledge, definitions, and hard boundaries on what to resolve versus what to escalate. CTO John McRaven said that in finance the model can't be the whole system, so Kepler treats it as one stage in a pipeline. He added: "Prompt engineering optimizes a call while content engineering optimizes the system around it."